Checking how a funnel is performing, drafting an email campaign, reviewing the orders placed in a store, finding a contact, revising a course's content and managing form submissions are all jobs that a ClickFunnels user can ask Claude to do. What makes these requests possible is the ClickFunnels connector, which joins Claude to the user's ClickFunnels account and appears in the Claude marketplace.